# Questions a signer may ask before approving a Claude AI use policy

The signer is the leader who approves the policy. An admin on a Claude Team or Enterprise plan can prepare these answers.

**What should I read about our data?**
Two Privacy Center articles are the ones to forward to whoever signs: "Is my data used for model training?" and "How long do you store my organization's data?"

**Legal or the board wants the formal documents. Where are they?**
Point them to the Anthropic Trust Center and the Data Processing Addendum. Between them they cover certifications, sub-processors, security documentation and the contractual data terms.

**How would we find out if Anthropic's data handling changed after we sign?**
Several channels carry that news. Help Center release notes and in-product notifications are worth following. The Trust Center has a Subscribe to updates option, and the Privacy Center and the Commercial Terms should be watched as well.

**The policy says to use our account. Can people still open personal Claude accounts with their work email?**
They can be prevented from creating new ones on either plan. The organization verifies its email domain and switches on Restrict organization creation. Once both are done, nobody can set up a new personal Claude account with a work address. The remaining ways in lead to the organization's account: an invitation, an invite link, or organization discovery, which prompts staff on the domain to join when they sign up.